**Why is the old rule still in force after editing a Claude Tag domain entry?**

An edit that would give a domain entry the same `match` and `action` as another entry in its Bundle is refused, so the entry's earlier allow or block behavior continues. Check the other entry, whose ID is in `error.details.domain_id`. Where it takes the place of the entry you were editing, delete the entry you were editing. The Claude Tag API (beta, Claude Enterprise organizations only) labels this `409` response `domain_already_exists`.